**Briefing: how the `k12-lesson-plan-creation` skill fits a lesson into one class period**

The `k12-lesson-plan-creation` skill, in the GitHub repository anthropics/k12-teacher-skills, sets its timing and workload rules in its output contract, `references/output.md`. A phase is one timed part of a lesson, and the contract accounts for every minute of the period through those phases.

**The arithmetic of the period.** The phases add up to exactly the stated class period. Each phase's minutes already include the transitions it causes, such as handing out, regrouping and collecting, at a pace that real students of that grade manage. No transition time is held back as invisible buffer. A phase that begins with passing out a worksheet and ends with collecting it counts both moves in its own minutes.

**The amount of student work.** Work is sized to the class period, so a typical student finishes the worksheet within the minutes its phase allows.

**The reading load.** Text for students is pitched at their reading level, and a teacher can state that level separately from the grade. The statement "my 6th graders read at a 2nd–4th grade level" calls for grade-6 content delivered in short sentences and everyday words, one instruction at a time.

**The materials load.** The starting kit is the board, projector and paper that every classroom has, plus the lesson's own pages. An extra printable or manipulative is added only when the activity genuinely needs it, since the worksheet can usually carry the same thinking work. When cards, mats or a template do qualify, they ship with the package, while equipment the classroom owns is just listed.